A regulatory affairs associate wants the opening pledge of a study document to name the specific US rules by number. She is reviewing the two options that the clinical-trial-protocol skill for Claude Code, in Anthropic's anthropics/healthcare repository, offers for its Statement of Compliance.

The first template statement does this. It says the trial will be carried out in accordance with International Conference on Harmonisation Good Clinical Practice (ICH GCP) and the US Code of Federal Regulations (CFR) applicable to clinical studies, listed as "45 CFR Part 46, 21 CFR Part 50, 21 CFR Part 56, 21 CFR Part 312, and/or 21 CFR Part 812". It also addresses training. National Institutes of Health (NIH)-funded investigators and clinical trial site staff who are responsible for the conduct, management or oversight of NIH-funded clinical trials are stated to have completed Human Subjects Protection and ICH GCP Training. The second template does not list part numbers.